A real-estate listings startup has just pointed its Claude-based description writer at a new storage bucket and a new encryption key in Google Cloud. A tidy-minded administrator is about to delete the old bucket and revoke the permissions on the old key.

The cleanup has to wait. The startup uses Enterprise Frontier Safeguards (EFS), in beta on Google Cloud's Agent Platform, which stores encrypted copies of covered prompts and responses in Cloud Storage buckets with optional Cloud KMS keys. After a key or bucket setting is replaced, removed, or turned off, the old key or bucket must keep working in Google Cloud, with the access that the customer granted left intact. Anthropic still needs it for the data already stored.

Both halves matter: the resource stays, and so do its permissions. Retrieving the project's data controls, through the beta data controls API, shows how long to keep them.